**Comparing downloaded artifact text with its hash**

Text fetched from the `content` field of the Claude API's artifact `/content` compliance endpoint can be checked against a hash that the API provides. Encode the text as UTF-8, compute its MD5 digest, and write the result as lowercase hex. That string corresponds to what the sibling metadata endpoint, `GET /v1/compliance/apps/artifacts/{artifact_version_id}`, reports for the version in its `md5` field.